**Q: After upgrading the Anthropic Java SDK from an early 0.x build, the client throws over our Jackson version. Our old build never did. Is this a bug?**

Throwing on an incompatible Jackson version is intended behavior. Jackson is a JSON library for Java, and the Anthropic Java SDK added its compatibility checks in two steps. Version 0.7.0 (2025-03-06) began detecting binary-incompatible Jackson versions. Version 0.9.0 (2025-03-25) then made the client throw on an incompatible Jackson version. A build older than 0.9.0 predates the throwing behavior, which fits what you saw. Version 0.9.0 also added support for a lower Jackson version. Check which Jackson version your project actually resolves, since that is what the error concerns.